**I'm writing a test fixture for our parser. What does a default Claude Messages API response look like when the model did think?**

Expect a `thinking` block first and a `text` block after it. Here is the shape for `claude-opus-5-6` called with `thinking` set to `{"type": "adaptive"}`:

```json
{
  "content": [
    {
      "type": "thinking",
      "thinking": "",
      "signature": "EosnCkYICxIMMb3LzNrMu..."
    },
    {
      "type": "text",
      "text": "**Apply the 25% discount first, then the $15 coupon.** You'll pay **$81.00**. ..."
    }
  ]
}
```

The empty `thinking` string is correct, since the text of Claude's reasoning is hidden by default. The block still has its `signature`, an encrypted copy of the full thinking. Your parser should accept the empty string as normal and read the answer from the `text` block.